No chats in the requested period means no entry in the name lookup. This affects projects with IDs that begin with `claude_proj_` in the beta project reports of the Usage and Cost Analytics API on Claude Platform (header `analytics-usage-cost-2026-08-24`). The remedy works only for a project that had chat activity at another time: ask again over a longer period, which can reach back as far as January 1, 2026. The call is Get Chat Project Usage, and the period runs from `starting_date` to `ending_date` (`StartingDate` and `EndingDate` in C# and Go, `startingDate` and `endingDate` in Java and PHP).